Yuki advises a token project on its accounting setup. Before proposing rules she wants three things: which assets move through the books and whether they are verified, what kinds of actions occur, and who the project most often trades with.

The `tres-erp-rule-suggestions` skill from the TRES Finance plugin for Claude Code gathers all three for its transaction profile by counting grouped `subTransaction` records. Asset classes come from grouping by `asset.assetClass.name` and `asset.assetClass.verificationStatus`, limit 500. Financial actions come from grouping by `type`, limit 50. Top counterparties take two separate queries, one by `sender` and one by `recipient`, each limited to 30:

```graphql
query {
  subTransaction(groupBy: ["sender"], aggregations: [{field: id, function: COUNT, alias: "count"}], aggregationLimit: 30)
  { groupedAggregations { groupKey results { alias value } } }
}
```

The recipient query is identical except for `groupBy: ["recipient"]`.